Solar installers use a quoting app that asks Claude to look up roof data, panel prices and local sunlight hours before it proposes a system. The developer wants Claude to pace itself over the entire job, from the first lookup to the finished proposal, and has been pasting "keep it short overall" into the prompt.

The Claude API has a feature for this: the task budget. It gives Claude a target for the turn. In a tool loop, the turn is everything Claude does from the installer's question to its full response, however many requests the lookups take, because returning a tool result continues the turn and doesn't open a new one. That scope matches the job. `max_tokens` can't do the same work, since it covers one request at a time. The app keeps `max_tokens` for each request and adds a task budget for the quote as a whole.